**What happens if a web tool's allowlist names a domain that my `limited` Managed Agents environment doesn't permit? Loud failure or silent?**

It depends on how the session starts. In Claude Managed Agents (beta), when an enabled web tool has an `allowed_domains` entry outside the environment's `allowed_hosts`, creating a session fails with a 400 error. A session update that adds such an entry fails the same way.

Deployments behave differently. A session that a deployment starts, whether on its schedule or by a manual run, is created anyway, and the tool then returns nothing from hosts outside `allowed_hosts`. If a deployed agent gets nothing from a site, compare the two lists.